It is late, and Diego, the on-call engineer for a recipe assistant, wants a quick look at what Anthropic has on file for one customer. He has a terminal, an API key and the customer's `uprof_` identifier, and no wish to write a script.

A single curl command against the Claude API does the job. Get User Profile is a beta endpoint that returns the stored record, called a user profile, for an entity the platform serves. Diego sets `USER_PROFILE_ID` and `ANTHROPIC_API_KEY` in his shell and runs:

```bash
curl https://api.anthropic.com/v1/user_profiles/$USER_PROFILE_ID \
    -H 'anthropic-version: 2026-10-21' \
    -H "Authorization: Bearer $ANTHROPIC_API_KEY"
```

The profile ID goes at the end of the URL, the version header is `2026-10-21`, and the key travels as a bearer token in the `Authorization` header. A 200 response contains the profile as JSON.